**Questions from teams that already have Claude in Slack**

Claude Tag is Claude working in Slack channels, on Team and Enterprise plans. These answers are for an Owner whose team used the earlier Claude in Slack.

*Is there a separate setup path for us?*
No. The standard Claude Tag steps apply, and the existing app stays in the workspace.

*The app is already installed. Can we skip the install?*
Click **Add to Slack** on the listing at claude.com/claude-for-slack anyway. Doing so reinstalls over the existing app with its current permissions, and your settings are kept.

*Where does setup begin?*
Go to `claude.ai/admin-settings/claude-tag` and click **Start setup**. The button reads **Resume setup** if setup was started before. If the page offers **View setup guide** and **Go to chat** instead, the account you signed in with can't run setup.

*Which steps will we see?*
The sequence is pairing the Slack workspace, connecting GitHub, buying usage credits, and launching Claude Tag. The two middle steps are conditional. **Connect GitHub** shows up only if your organization hasn't installed the Claude GitHub App, and it can be skipped. **Buy usage credits** shows up only if your organization has no credits and pays by card in US dollars.

*Can setup be split over two sittings?*
Yes. After the workspace is paired you can leave, and **Resume setup** picks up at the following step. The launch step is the exception to saved progress: whatever you choose there, such as channels, is kept only once you click **Launch Claude Tag**. It is best opened when you are ready to finish it.